One IAM role with read access to the whole bucket is the first draft at a home-repair marketplace. Everyone who handles Anthropic's investigation requests would share it, from alert sorters to investigators.

For the Case bucket of Enterprise Frontier Safeguards (beta) on Claude Platform, Anthropic recommends splitting access by prefix, so that people who triage alerts don't see prompts and responses. Triage reads `review-cases/` and `review-notices/`; reviewers also read `transcripts/flagged/`, which holds copies of the messages.

On Amazon S3, reading a prefix takes three permissions:

* `s3:GetObject` on the prefix
* `kms:Decrypt` on the bucket's key
* `s3:ListBucket` on the bucket, limited to the prefix with an `s3:prefix` condition

The condition matters because the rest of `transcripts/` can hold requests that never lead to a Safety Case, the name for an investigation request. The draft becomes two roles, each scoped to its own prefixes.